`plugin.json` and `marketplace.json` are the two file names that let you pick which checks Claude Code's `claude plugin validate` command applies to a manifest file. Naming the file `plugin.json` selects plugin manifest validation, and naming it `marketplace.json` selects marketplace validation, so Claude Code doesn't have to infer the type from the fields. Location matters too: any file with a different name that lives in a `.claude-plugin` directory is validated as a plugin manifest.